Mei inherited the plan for a desktop client at a publishing house. The previous developer's checklist includes telling servers which top-level folders are available, carrying log output over the protocol, and passing along a server's need for more input. She has time for only part of it and wants to know which items rest on parts being phased out.

In the Model Context Protocol (MCP) specification version 2026-07-28, three items are marked deprecated. Two are client features: sampling and root directory lists. The third is a utility: logging.

Elicitation, through which a server obtains additional input from the client, remains a client feature. Argument completion and pagination remain utilities.

On Mei's checklist, the folder list and the log output both rest on deprecated parts, while the extra-input item maps to elicitation. Client features and utilities are optional components, so her client MAY implement only those it needs.